A help desk technician is on a call with an engineer whose coding assistant stopped launching on a Windows workstation. She asks what happened just before, because with Claude Code on Windows the timing decides the fix.

If `'claude' is not recognized` appeared right after an update, the step is to restore `claude.exe` from its backup. The same applies when `Couldn't start C:\Users\you\.local\bin\claude.exe` shows up right after an update. When the `Couldn't start` message appears at any other time, the engineer should follow the fix written in the message itself.

The technician may also have him run this lookup:

```powershell
where.exe claude
```

If it answers `INFO: Could not find files for the given pattern(s).`, the next thing to check is whether Claude Code is installed on that machine at all.